`ClaudeAIChatOrgSharingEnabled`, with type `claude_ai_chat_org_sharing_enabled`, is an entry in the `updates` array of a `ClaudeOrganizationSettingsUpdated` activity in the Claude Compliance API. It records a change to the Claude.ai setting that lets members share a chat with everyone in the organization. The activity comes from `GET /v1/compliance/activities`, and the entry's `current_value` and `previous_value` are each an optional boolean or null.

```json
{
  "type": "claude_ai_chat_org_sharing_enabled",
  "current_value": false,
  "previous_value": true
}
```